To inspect an incoming message before Claude sees it, or to withhold it, a Claude Code mod hooks the `session.receive` event. The content is in `e.text`, and `e.origin.kind` indicates where it came from, for example `task-notification`, `scheduled-trigger`, or, for another session or agent, `peer` or `peer-send-message`. Withholding takes a return value of `{ consumed: reason }`, while `next(e)` lets the message continue as it is. Don't filter on the sender's name, since the sender chooses that text freely.

```javascript
on('session.receive', async ($, e, next) => {
  if (e.origin.kind === 'scheduled-trigger') return { consumed: 'handled by the mod' }
  return next(e)
})
```